Kwame leads a team of three backend developers. A colleague asks him how stale local branches actually get deleted by their cleanup tool, and whether anything is printed so they can follow along.

They use the `clean_gone` command from the commit-commands plugin in anthropics/claude-plugins-official. For each branch marked [gone], meaning deleted on the remote yet still present locally, the script first handles any associated worktree and then deletes the branch:

```bash
echo "  Deleting branch: $branch"
git branch -D "$branch"
```

The flag is the capital `-D`. Progress messages appear along the way: "Processing branch" when the loop reaches a branch, "Removing worktree" if a worktree is being taken away, and "Deleting branch" just before the deletion. Kwame's colleague can read those lines to see each branch name as it is processed.